`allowed_domains` and `blocked_domains` are the domain filters on the Claude API web search tool: the first restricts results to the listed domains, and the second excludes the listed domains. They are mutually exclusive, and sending both produces a 400 error. Each entry is a bare domain, optionally followed by a path, with no scheme in front.

```json
{
  "type": "web_search_20250305",
  "name": "web_search",
  "allowed_domains": ["example.com/blog"]
}
```